**Q: I just agreed to sponsor an MCP SEP, and I'm worried I now have to code-review a pile of conformance tests. Do I?**

You don't. SEP-2484, the Model Context Protocol proposal created 2026-03-27, leaves review of test code to the conformance repository's normal PR review. Your job as sponsor concerns the traceability file, the `sep-NNNN.yaml` file that maps each normative requirement to a check or a documented exclusion. You verify that it is complete, meaning each MUST, MUST NOT, SHOULD and SHOULD NOT (and their RFC 2119 equivalents) in the SEP's Specification section has a row. If there is doubt about whether a sentence is a normative requirement, that decision is yours as sponsor.